**Q: If I switch `bash` or `edit` on or off individually in `anthropic_beta_agent`, that wins over the toolset-wide default, correct?**

Correct. In the Anthropic Terraform provider, the `bash` and `edit` blocks under `tools.agent_toolset_20260401.configs` each have an optional Boolean named `enabled`. It sets whether that tool is enabled and available to Claude, and it overrides the setting in `default_config`, the default configuration applied to all tools in the `agent_toolset_20260401` set. The following configuration makes `edit` available to Claude and takes `bash` away:

```terraform
tools = [{
  agent_toolset_20260401 = {
    configs = [
      { bash = { enabled = false } },
      { edit = { enabled = true } }
    ]
  }
}]
```